**Q: I want to wipe `data/` and provision my Claude Platform MCP tunnel again. Anything that could bite me?**

Yes, the certificate cap. An empty `data/` directory is one of two conditions that make `setup init` generate and register a new CA; the other is a changed `TUNNEL_ID`. At most two certificates can be active, so if both slots are taken, revoke one in the Claude Console before you run setup.

If all you want is to repeat the step, don't wipe anything. `setup init`, which `docker compose run --rm setup` executes, is idempotent over `data/`. A re-run picks up the tunnel ID and CA already stored in that directory and never creates a second tunnel. MCP tunnels on Claude Platform are in research preview.